**Allow API keys to perform sensitive actions** may already be on in a Claude Console organization even if none of its admins enabled it. Anthropic turned it on in some organizations so that existing scripts would keep working. The setting lets API keys send Admin API requests that change access, weaken protections, or move data, and its current state is shown on the Security page at https://platform.claude.com/settings/security.